**Short version, please: what does it take to get Claude Desktop off the Salesforce beta?**

It takes three steps, which you should finish before Salesforce retires the beta MCP server (URL ending in `headless-360`) on March 8, 2027:

1. A Salesforce admin repeats the whole org preparation: agent registration, copying the Consumer Key, and activating the Salesforce MCP server. The result is a new Consumer Key.
2. Update the Salesforce plugin marketplace entry and the managed MCP server entry to the current values, including copies in any group's permission policy.
3. Each user installs the new Salesforce plugin in Claude Desktop and connects it.

Coordinate steps 2 and 3, since changing the entries breaks the beta's plugin for users.